While drawing an all-time history chart for a sports league's back office, a developer notices something odd. Almost every Claude event starts in one particular month, though staff used Claude earlier, and a few stray entries are older than that.

Both observations match how the Compliance API Activity Feed records history. Recording starts when the Compliance API is first enabled for the organization, and activity from before that moment is never backfilled, so earlier chats and uploads are absent. The stray entries have their own explanation: for an organization enrolled in Access Transparency, those events are recorded even while the Compliance API is off, and some can predate first enablement.

The chart should therefore label the enablement date as its start, rather than the oldest `created_at` it finds. Activities are retained for 6 years, which bounds how far back the feed reaches.